# Checklist before you link a cloud account

Four checks head off common errors when you link an AWS account, Google Cloud project or Azure subscription in Anthropic's Verification Portal for Claude Platform.

- [ ] **You're signed in to the intended organization, with a role that can link accounts.** If the portal shows “Admin access needed”, look at the organization first and reopen the portal in the correct one if necessary. When both the organization and the role are right, click **Try again**. When you don't have the role, hand the task to someone who does.

- [ ] **The page has a Link account button.** It's missing when the portal says “You have view-only access here”. Resist changing organizations to make it appear, because a link made that way isn't one that you can move later. An admin of all the organizations linked to yours in the portal can link the account, or you can contact Anthropic support.

- [ ] **No other organization of yours holds this account.** Each account can be linked in just one place at a time. “This account is already linked somewhere else” therefore won't clear on a second attempt, and moving the account goes through your account team or Anthropic support.

- [ ] **For Google Cloud, you know whether a domain-restricted sharing policy applies.** Such a policy limits IAM grants to your organization's members, so it can block the role grant to Anthropic's verifier service account. The setup command then fails with “do not belong to a permitted customer” or “not in permitted organization”. Your Google Cloud organization admins need to allow the grant, and their change can take as long as 15 minutes to apply.